With the advisor tool, one Claude model can ask another for guidance while it is still generating. The model doing the work, called the executor, is the faster of the two. The model being consulted, called the advisor, is the more capable one. On Claude Platform the executor uses this consultation mid-generation to obtain either a plan or a course correction.